**Q: How do I tell ahead of time whether adding reviewers will hit a cap on my workflow run, and what's the fix?**

Do the arithmetic on your largest expected batch. A dynamic workflow run in Claude Managed Agents (beta) has a limit of 1,000. With one agent per item, a second-look review adds about one more agent per item, which roughly doubles the count: 600 reports become about 1,200. Items that fail review are also redone and reviewed again, so leave margin.

When the job could go over, change the system prompt so that each agent takes several items:

```text
In a run, have each agent take several reports. Then have a second agent review every report, not only the flagged ones.
```

The agent writes the workflow from its prompt, so batching this way keeps the review of every item in place.